A developer whose Python application already loops through a conversation with the Claude API and routes tool calls may want Claude to gain one more capability. Two new pieces get written: the function that does the work and the schema that describes it to Claude. Two existing places then get edited. The schema joins the tools list in the conversation loop (`run_conversation` in the Claude Academy course "Building with the Claude API"), and the router `run_tool` receives a case for the new name. Together these make up the four-step pattern for adding tools, which assumes the loop and router are already built.